A nonprofit's grants manager is about to send Claude a long request about a funding workbook: work out how the tabs connect, add trend visuals, comment the tricky formulas, then project forward. She wonders whether anything would help Claude with the layout and logic of a job that has this many steps.

Extended Thinking is the option to turn on. With it enabled, Claude can develop sophisticated layouts and logic during multi-step tasks, which describes her request well.

It is optional for spreadsheet work. The required pieces are different: she must upload the spreadsheet so that Claude can read formulas and trace references, and she must enable file creation in settings to get back an extended version with working formulas.